**Worked example: a JWT bearer credential measured against its limits**

A team adds an `oauth2_jwt_bearer` credential to a Claude Tag Bundle with the Python SDK. With this type, Claude Tag signs a JSON Web Token (JWT) and exchanges it for an access token. The Claude Tag API is in beta and open to Claude Enterprise organizations only.

```python
from pathlib import Path
import anthropic

client = anthropic.Anthropic()

credential = client.beta.organization.claude_tag.bundles.credentials.create(
    "capp_011CZkZjLP1cWxj5EtMmdgbq",
    display_name="Customer records",
    allowed_hosts=["crm.example.com"],
    auth={
        "type": "oauth2_jwt_bearer",
        "private_key": Path("private-key.pem").read_text(),
        "token_endpoint": "https://login.example.com/oauth2/token",
        "issuer": "crm-client",
        "audience": "https://login.example.com",
        "jwt_lifetime_seconds": 600,
    },
)

print(credential.id)
```

Each value can be set beside its limit.

`display_name` is "Customer records", far below the 255-character maximum. `allowed_hosts` has one entry, which meets the minimum of the 1–100 range. The request omits `path_prefixes`. Had the team narrowed the paths, it could have listed no more than 8 prefixes of 128 bytes or less each.

Inside `auth`, the contents of `private-key.pem` must fit in 65,536 bytes. That ceiling is the same one that applies to `key` in a `gcp_service_account_key` credential. The strings `token_endpoint`, `issuer` and `audience` may each run to 4,096 bytes, and the optional `subject` and `scope` would have that same allowance.

`jwt_lifetime_seconds` sets how long the JWT is valid. The value 600 lies within the permitted 1–3,600. A two-hour lifetime of 7,200 would be refused, and so would 0.

One condition lies outside the request body. The Bundle must hold fewer than 100 credentials, with those added by people counted in. Otherwise the call returns `400` with `credential_limit_exceeded`, even when every field is valid.